Staging runs in Docker Compose, a demo runs directly on a machine, and production is installed with Helm. The maintainer of a museum audio-guide agent wants one way for all three servers to sign in to HashiCorp Vault.

The `approle` login method fits each case. On self-hosted Claude Managed Agents, it is the method for Docker Compose, for a host, and for the server Helm chart. It belongs in the `secret_store` block, which sends new vault credentials' secrets to Vault. The server logs in with two items: the role ID in `approle.role_id`, and a secret ID that it reads from the file at `approle.secret_id_file`.

```yaml
secret_store:
  type: hashicorp_vault
  address: https://vault.internal:8200
  prefix: cma-server/prod/
  approle:
    role_id: <role-id>
    secret_id_file: /run/vault/secret-id
```

Only one login method may be set, so `kubernetes` and `token_file` are left out. With the Helm chart, the secret ID file is mounted under `/run/cma-server/extension-files/`.